**Replacing, removing, or keeping a field when a refused Claude request is retried**

To change a setting on a retry, give the field a value. To drop it, set the field to `null`. To carry it over from your request, don't mention it. Inside `output_config`, make that choice per subfield. Changes made for the first retry don't carry into the second, because every attempt starts again from the request you originally sent. These are the merge rules for fallback list entries in the client-side refusal fallback middleware, a beta feature of the Claude SDKs.